**Decision Guide: Does the Revealed Connector for Claude Suit Your Team?**

Four questions help a commercial team decide whether to add the Revealed connector from the Claude marketplace. Revealed is an account intelligence product for teams selling into healthcare and life sciences, and the connector brings its data into Claude.

**1. Do you have a Revealed account?** The connector requires one, so without an account it cannot be used. With an account, access is scoped to your own Revealed workspace and account book.

**2. Does your work match the stated uses?** According to Revealed's marketplace listing, the teams that use it are Sales, Marketing, and RevOps. The listing gives four uses: running daily triage, getting ready for meetings, deciding which accounts to prioritize, and basing outreach on a real, recent signal.

**3. Is this the information you want in Claude?** With Revealed connected, you can stay in your workspace and pull your buying-group map, the newest change signals on your target accounts and on the people within them, and next-best-action recommendations in ranked order.

**4. Do the available tools cover what you need?** The connector's full set is 14 tools:

```
get_account
get_account_brief
get_company_signal
get_company_signals_by_tag
get_person
list_accounts
list_people
list_personas
list_tracked_signals
mcp_status
plan_usage
recent_changes
recommended_actions
top_actions
```

A team that answers yes to all four questions matches what the listing describes. A team that answers no to the first needs a Revealed account before the other three questions apply.